**The sound heard after pressing the speaker button**

Turning on theme sound in the Claude Desktop app's Code tab, or choosing a volume from the menu beside the speaker button, plays a single short sound. That sound is one of the cues defined by the Claude Code mod's theme. If the theme has a `send` cue, the user hears it. Otherwise the app tries `done`, then `tool`, `compact`, `ask`, and finally `error`, stopping at the first that exists. Theme sound requires Claude Code v2.1.329 or later, and it plays only in the Desktop app.